To make repeated runs of a Claude eval comparable, fix the seed wherever randomness is used and sort every collection whose order has an effect, for example one that reaches the model or the grader. Run the calls with the same sampling parameters that are planned for production. An eval harness that follows these three practices has what is called a deterministic setup.